The Sales plugin from Anthropic's repository anthropics/knowledge-work-plugins installs with two commands, run in order. The first adds the repository as a plugin marketplace, and the second installs the plugin from that marketplace under the identifier `sales@knowledge-work-plugins`.

```bash
claude plugin marketplace add anthropics/knowledge-work-plugins
claude plugin install sales@knowledge-work-plugins
```